**Q: Terminal session, PR already open. `/ship` said "Nothing pushed" plus a sentence about my unpushed commits. Is Claude still following the PR?**

No. In a terminal, `Nothing pushed` or `Nothing committed or pushed` with a sentence about unpushed commits means that Claude Code's `/ship` didn't push them, for example because a file in them has a name such as `password.txt`. No watch (Claude's ongoing work on the pull request) starts, and a watch already running on that pull request in this session ends.

If the commits should go up, run the `git push` line shown in the message. If not, take the file out of every unpushed commit. Then run `/ship` again.